Reviewing a pull request for a pet-grooming scheduler, a developer sees the same empty value three times in one call and assumes it wipes three things. Only two of them are removals.

The call is a Python update to an agent in Claude Managed Agents (beta):

```python
cleared_agent = client.beta.agents.update(
    agent.id,
    description=None,
    metadata={"team": None},
    multiagent={"type": "multiagent_20261001", "workflows": None},
)
```

Each `None` acts according to its position. On `description`, it clears the text. Inside `metadata`, which merges per key, it deletes the `team` key and preserves the others. Inside the `multiagent` block, which governs handing work to other agents, it resets `workflows` to its default. That default is on, so the third `None` turns dynamic workflows on. The reviewer should confirm that the author intended that outcome.